**How long each step of an OAuth connection stays valid**

An app on the Claude Platform OAuth beta has 10 minutes and one use for the reference returned by its pushed authorization request, the `request_uri`. After approval it has 5 minutes and one use for the authorization code. API calls then rely on the `access_token` for at most 1 hour. Renewal is possible for up to 1 year, counted from the code exchange no matter how often the app refreshes, through the `refresh_token`. The response fields `expires_in` and `refresh_token_expires_in`, when present, override these figures.